**The sampled flag in Claude API tracing**

W3C trace context travels in a header named `traceparent`, which includes a *sampled flag*. The Claude API reads this flag on incoming requests, and its value affects two things differently: the API's own OpenTelemetry spans, and the context that the API hands to MCP servers.

The API's own spans depend on two conditions. First, an enabled *destination* (the setting that names your OTLP endpoint and its credentials) must cover the workspace. Coverage that has just begun may need up to a minute before spans show up. Second, the flag must not be off: a request whose `traceparent` header has sampling turned off produces no span from the API.

Propagation to MCP servers follows a separate rule. For servers attached through the Messages API's MCP connector or the Managed Agents MCP connector, the API sends a `traceparent` in either of two cases: your request included the header, or a destination receives that request's spans. The value arrives in `params._meta` of MCP requests such as `tools/call`. In a `tools/call` request it references the MCP client span, so a server that uses it as the parent places its spans beneath the API's spans.

The two rules meet when a client sends the header with sampling off. The API records nothing for that request, yet the MCP server still receives the `traceparent`, with the flag preserved as off. By reading the flag, the server can tell whether to record spans of its own.